**Finding weaknesses early and improving with data**

A team building on the Claude API may want to spot a prompt's weak points before they turn into production issues, judge one prompt version against another objectively, and make changes confidently because the improvement can be measured. The larger aim behind all three is a more reliable AI application. These outcomes come from basing decisions on metrics from an evaluation pipeline, the data-driven method known as the evaluation-first approach.